The ai-governance-legal cold-start interview suggests two practical ways to uncover shadow AI, meaning AI in use beyond a company's approved tools. For tools that employees adopted informally, it recommends checking with IT on SaaS spend, browser extension usage and DLP alerts. For AI features hidden in vendor products, it recommends asking the vendor directly: "Does your product use AI or machine learning for any feature we've enabled?"